Creating agents, setting up environments and running sessions in the Claude Managed Agents beta all depend on one header value. That same value also turns on Events, Session Resources and Session Threads, along with Outcomes, Multiagent, Vaults, Credentials and Deployments. The header that covers this whole group is `managed-agents-2026-04-01`, which on raw HTTP is sent like this:

```
anthropic-beta: managed-agents-2026-04-01
```